`methods` is an optional array of strings on two activities in the Claude Compliance API (`GET /v1/compliance/activities`): `ccr_agent_proxy_rule_created` and `ccr_agent_proxy_rule_updated`. It lists the HTTP methods, such as `GET`, that an agent proxy rule matches, where a rule is what decides the handling of a session's matching outbound requests. On the updated activity, the list describes the rule after the update. An empty list does not mean that nothing matches: it means the rule matches every method.